**The EU AI Act and high-risk life sciences AI**

Anthropic's Enterprise AI Transformation Guide for Life Sciences treats the EU AI Act as one of the governance frameworks most likely to apply to life sciences organizations. The Act concerns organizations that operate in Europe or serve European patients. According to the guide, it classifies certain life sciences AI systems as "high-risk," and that label triggers extensive requirements in five areas.

The first area is risk management. A high-risk system needs a risk management system with documented assessments and mitigations, and these must extend across the whole system lifecycle.

The second is data governance, which the guide describes as keeping training and reference data "relevant, representative, and free from bias."

Technical documentation is the third area. It is maintained throughout the lifecycle and covers five subjects: design, data characteristics, testing, change logs, and instructions for use.

The fourth area, human oversight, is a matter of architecture. It must be built into the system so that people can interpret outputs and override them when needed, and those people must be trained to do so.

The fifth area groups robustness, accuracy, and cybersecurity. Each must be appropriate to a high-risk system, with monitoring after deployment.

Three of the five areas carry an explicit ongoing duty in Anthropic's summary. Risk assessments and mitigations span the lifecycle, documentation is kept up throughout it, and monitoring continues once the system has been deployed. The classification covers certain systems only, so the guide does not describe every life sciences AI application in Europe as high-risk.